An absolute location that starts with `/`, uses only printable ASCII, stays within 1024 characters and contains no ".." segment is what Claude Managed Agents on Amazon Bedrock (beta) expects when you name a folder or file already present in the sandbox. Template variables such as `{session_id}`, which the `s3_uri` of an S3 resource may contain, are excluded here. That location goes in `path`, which every `sandbox_path` resource in the create-session request must include:

```json
{ "type": "sandbox_path", "path": "/opt/config/rules.md" }
```